**Q: When did Gamma launch, and what did people use it for at first?**

Gamma, the AI-powered presentation platform, launched its app in March 2023 with a video that quickly went viral. "Ever since then, it's been a runaway train," co-founder Jon Noronha says in Anthropic's customer story on the company. According to that story, users immediately loved Gamma for two main use cases. The first was generating presentations from scratch. The second was iterating on slide content and design, meaning revising the wording and look of slides.